**Q: Must I kill the terminal after an `org:admin` session with the `ant` CLI? I have work open in it that I'd like to continue.**

You can keep it. The Claude Console admin sign-in changed two environment variables in that shell alone: it unset `ANTHROPIC_API_KEY` and exported the admin token as `ANTHROPIC_AUTH_TOKEN`. Reverse both by hand. Remove the token first:

```bash
unset ANTHROPIC_AUTH_TOKEN
```

Then set `ANTHROPIC_API_KEY` again, if you use an API key there. Closing the shell is the other way to undo the same two changes, and either one is enough. The active profile is a separate matter. The sign-in made `admin` active for your other shells too, so switch back with, for example, `ant profile activate default`.